An on-call engineer at a food delivery company often asks Claude Code to find out what went wrong overnight. The log runs to 10,000 lines, so she has started copying the interesting parts into a smaller file by hand before asking.

A custom hook can do that trimming for her. Hooks in Claude Code can preprocess data before Claude sees it. Instead of Claude reading the whole 10,000-line log file to find errors, a hook can grep for `ERROR` and return only the matching lines. That reduces the context from tens of thousands of tokens to hundreds.

The saving matters because Claude Code token costs scale with context size: the more Claude processes, the more tokens are used. With the filtering moved into a hook, the irrelevant lines never enter the conversation and her manual step goes away.